A member of a single Claude Console organization has one thing to choose when first signing in from the command line: the workspace. Members of several organizations pick the organization, then the workspace. Both prompts belong to the first `ant auth login` of the `ant` CLI.

Moving to another workspace or organization later, or signing in to the Claude API from a machine without a browser, is handled through the CLI authentication options.